# Design note: taking an idea through MCP's Extensions Track

**Situation.** A team has an idea for the Model Context Protocol (MCP) whose shape allows it to live as a protocol extension. MCP's path to working group sponsorship asks authors to try an idea as an extension first where that is possible, so the plan is an Extensions Track Specification Enhancement Proposal (SEP).

**Review bar.** Choosing this type does not lighten the review. An Extensions Track SEP receives the same review and acceptance as a Standards Track SEP.

**Number of proposals.** Reaching Stable takes two SEPs. Acceptance of the first moves the extension to Beta, and a second one moves it to Stable.

**Preparation.** Before review, the team will:
- check the idea against the current roadmap focus
- raise it with the working group covering the area, in its Discord channel or at a meeting
- reach consensus there and draft a SEP the group wants to sponsor
- read the design principles
- build a prototype that satisfies the Prototype Requirements

The working group, not the team alone, then brings the SEP to the Core Maintainers.

**Work after acceptance.** Acceptance leaves tasks for the author. The same pull request gains the specification prose, `schema.ts` changes together with regenerated output, a changelog entry, and whatever documentation edits are required. The reference implementation is finished wherever it already lives: an SDK branch, a fork, or a standalone repository. For Standards Track SEPs with observable protocol behavior, a conformance scenario and `sep-NNNN.yaml` must also be merged. Final status does not depend on SDK implementations.